After swapping models in a warehouse-slotting agent on Claude Managed Agents, a developer notices that far more requests include reasoning, although her configuration says nothing about it for either model.

Claude Managed Agents has its own thinking settings for each model, and they apply when no thinking setting is sent. Thinking is reasoning that the model does in addition to its answer. An identical blank configuration can therefore behave differently from model to model.

In Anthropic's October 2026 test on 79 scripted tasks, no thinking setting or output limit was sent for either model, and Claude Haiku 5.5's effort was set to `medium`. Claude Haiku 5.5 used thinking in 59% of requests, and Claude Haiku 4.5 in 22%. The developer should read her own before-and-after numbers the same way: they compare each model as served, not two models at equal settings.